Two model names need attention when a migration involves the beta advisor tool: the executor's (the model that uses the tool) and the advisor's. Take a setup where Claude Opus 5.5 executes and Claude Fable 5.1 advises. That pairing is valid, since Claude Opus 5.5 accepts several advisors. Change only the executor to Claude Fable 5.2 and the request gets a 400 error, because this executor works solely with Claude Fable 5.2 or Claude Mythos 5.2. The fix is an advisor `model` of `claude-fable-5-2` or `claude-mythos-5-2`.